**If a state's Medicaid index page is broken or locked in a portal, how did the fraud-detection skill's scrape still find documents? I'm thinking of Pennsylvania and Wisconsin.**

The state Medicaid policy checklist in the fraud-detection skill of Anthropic's anthropics/healthcare repository records a route for each. In Pennsylvania, the index link list was broken on the new pa.gov site, so the PROMISe handbooks and per-provider-type billing-guide PDFs were found via `site:` search. In Wisconsin, the ForwardHealth Online Handbook is a portal app with an AMA license click-through and no static index. Its per-section archival PDFs are still reachable at `/kw/pdf/<slug>.pdf`. For both states, the checklist notes that curl returns 200 on these PDFs with no login.